The template check in breakdown-diagnosis, a skill in Anthropic's Claude for Manufacturing plugin, groups close-out notes by exact text to decide how each may be cited. Two of its outcomes allow citation. The same failure recurring on siblings of the same model is cited as a fleet pattern for that model, with the work orders named; the skill says this is exactly what the sibling search is for. A note that appears once counts as that asset's own evidence and is cited.